Sorting the current Claude models by context window produces only two groups, and sorting by max output produces the same two. The large group, at 1M context and 128K output, holds every current Fable, Mythos, Opus and Sonnet model plus Claude Haiku 5.5, so these limits cannot settle a choice among them. The other group, at 200K context and 64K output, has a single member, Claude Haiku 4.5 (`claude-haiku-4-5`).